**Why an export cannot be copied back into Office**

Restoring Claude Office add-in data by dropping an exported folder over Office's storage does not work. Windows keeps the live data beneath `…\2\[n]\EBWebView\Default\`, while macOS nests it in directories named with salted hashes, and the exported tree reproduces neither structure. The folder names in the copy were chosen so that a person can read them. This relabelling is how the export scripts in Anthropic's `claude-for-msft-365-install` plugin, `export-addin-data.sh` and `export-addin-data.ps1`, lay out their output.